Before an Apple TV or Apple Vision Pro simulator can be used in Claude Code Desktop's iOS Simulator pane (a macOS public beta), the Mac needs the runtime that matches the device. For an Apple TV that means the tvOS simulator runtime, and for an Apple Vision Pro it means the visionOS simulator runtime. Xcode's Components settings are the place to download either one if it isn't installed. You also need a simulator of that device type and Claude Desktop v18.35363.0 or newer.